A bookkeeper wants Claude to stop applying her year-end closing instructions until December, without losing them. Her Claude desktop app's sidebar leads to **Plugins**, and the menu beside her instructions offers two choices that she doesn't want to confuse.

Those instructions are a skill, a directory of instructions and resources that Claude loads for matching tasks. On the **Plugins** page, while a skill you created or uploaded is on, its menu has **Disable** and **Delete**. **Disable** turns the skill off, which is what she needs. **Delete** deletes it, and anyone she shared it with loses it too.

A skill that a colleague shared directly with her looks different on that page. While it's on, its menu has **Disable** in place of **Remove**, so she selects **Disable** to turn it off.